The Maintainer Nomination Checklist in SEP-2148 (MCP Contributor Ladder, created 2026-01-15) identifies who is being nominated as a Model Context Protocol Maintainer, for which specific area, and by whom. The sponsor must be a Maintainer or Core Maintainer, and the Core Maintainers must approve the nomination. The relevant lines of the template are:

```
**Nominee:** [GitHub handle]
**Scope:** [Specific area]
**Sponsor:** [GitHub handle, must be Maintainer or Core Maintainer]

**Core Maintainer Approval:**
- [ ] Approved by Core Maintainers
```